**Attributes of `anthropic.environment.work`**

The OpenTelemetry span `anthropic.environment.work`, emitted per work item in a self-hosted sandbox by the CLI and the Anthropic SDK in Python, TypeScript, and Go, has four string attributes:

- `anthropic.environment.id`: the environment ID.
- `anthropic.environment.work.id`: the work item ID.
- `anthropic.session.id`: the ID of the session that the work item belongs to.
- `error.type`: when a request ended the handling, the same value as on that failed request's span. Any other failure gives `client_error`.